Anthropic's article "How to integrate APIs seamlessly" (October 27, 2025) opens with three common ways that API integrations fail. First, authentication tokens expire during critical workflows and trigger 401 errors that cascade through a team's services. Second, rate limits silently throttle requests, which causes timeout failures downstream. Third, schema changes in third-party APIs break production integrations without warning. The article says such failures cost teams hours they cannot afford.